# Questions and answers: how thinking is chosen in Claude Managed Agents

**Can an agent be given `budget_tokens`?**
No. Extended thinking, the legacy feature in which a developer sends `thinking.type: "enabled"` and a token budget for Claude's reasoning, isn't available in Managed Agents. A thinking budget can be set only on the Messages API.

**Does an agent on a Claude 4.5 model go without thinking, then?**
It does think. For Claude 4.5 models, Managed Agents switches on manual thinking by itself. Manual thinking means thinking against a token budget, and here the budget is fixed and the developer can't change it.

**What happens when the agent's model is newer than Claude 4.5?**
Managed Agents uses adaptive thinking for those models, not manual thinking. Adaptive thinking is the recommended alternative to extended thinking.

**Which setting does the developer control?**
Effort is the setting to use, and it goes on the agent's model. It takes the place that a token budget would have in a Messages API request.

**Would calling the Messages API directly bring the budget back?**
It would for select models only. Extended thinking carries one of two statuses, available or deprecated, and the status depends on which model is called and on which platform it runs. Claude 4.7 and later models don't support it at all and return a 400 error for requests that use it. A direct Messages API call with a budget suits two cases: a model that rejects adaptive thinking, and existing code that sets a budget and hasn't been migrated yet. For a model that accepts both kinds of thinking, adaptive thinking is the one to use.